# Design Note: State and Limits in the TypeScript `MCPClient` Class

The TypeScript chatbot from the Model Context Protocol (MCP) client tutorial gathers its state in one class, `MCPClient`, and bounds each query with two constants.

## What the class stores

```typescript
private mcp: Client;
private _anthropic: Anthropic | null = null;
private transport: StdioClientTransport | null = null;
private tools: Anthropic.Tool[] = [];
private messages: Anthropic.MessageParam[] = [];
```

The connection to the MCP server consists of the SDK's `Client` and a `StdioClientTransport`. The tools sit in an `Anthropic.Tool[]` array. The conversation lives in `messages`, and because the class retains it, Claude can handle a follow-up question that refers to an earlier one.

## When the Anthropic client is created

`_anthropic` starts as `null`. A getter builds the Anthropic client lazily, meaning only at the moment it is needed:

```typescript
private get anthropic(): Anthropic {
  return (this._anthropic ??= new Anthropic({
    apiKey: process.env.ANTHROPIC_API_KEY,
  }));
}
```

The `??=` operator assigns on the first read of `this.anthropic`, and later reads return the same instance.

## How a query is bounded

```typescript
const ANTHROPIC_MODEL = "claude-haiku-5-5";
const MAX_TOKENS = 10000;
const MAX_TOOL_TURNS = 10;
```

The two limits measure different things. `MAX_TOKENS` supplies `max_tokens`, which caps thinking and reply together. Since `claude-haiku-5-5` thinks adaptively unless instructed otherwise, the value of 10000 is chosen with space for both. `MAX_TOOL_TURNS` counts rounds of tool calls, allowing at most 10 per query.

## What Claude is told

The system prompt is two sentences: "You are a helpful assistant. Use the available tools when they help answer the question."